# Worked Example: Joining a Zoom Video SDK Session on Android

The Zoom plugin is a partner-built Claude plugin, kept in the anthropics/knowledge-work-plugins GitHub repository, for planning, building and debugging Zoom integrations. Its Video SDK skill includes an Android example of joining a session, written as one Kotlin `suspend` function that takes a session name and a user name:

```kotlin
suspend fun joinVideoSession(sessionName: String, userName: String) {
  val token = tokenApi.getVideoSdkToken(sessionName, userName)

  val initResult = videoSdk.initialize(initParams)
  check(initResult.isSuccess) { "SDK init failed" }

  videoSdk.addListener(sessionListener)

  val joinResult = videoSdk.joinSession(
    sessionName = sessionName,
    userName = userName,
    token = token
  )
  check(joinResult.isSuccess) { "Join failed" }

  videoHelper.startVideo()
  audioHelper.startAudio()
}
```

Reading from the top, the function works through five stages in a fixed order: get a token, initialize the SDK, add a listener, join, and start video and audio.

The token comes before any SDK call. `tokenApi.getVideoSdkToken(sessionName, userName)` receives both of the function's arguments, and its result is stored in `token`. That value is not used again until `videoSdk.joinSession`, where it is passed as the named argument `token = token` beside the same session name and user name.

Initialization is next. The function keeps the return value of `videoSdk.initialize(initParams)` as `initResult` and tests it with Kotlin's `check`, whose failure message here is `"SDK init failed"`. Once that test has passed, `videoSdk.addListener(sessionListener)` registers the session listener, so the listener is already attached when the join call is made.

The join gets the same treatment as initialization. Its result, `joinResult`, goes through a second `check` carrying the message `"Join failed"`, and the two media calls come only after it.